**Why a repository can't connect Claude to your browser**

A checked-out repository is not allowed to switch on Claude in Chrome, the integration that gives Claude Code browser tools. Since `.claude/settings.json` and `.claude/settings.local.json` are both stored inside the project directory, Claude Code refuses to let either one enable the browser connection. When a project tries, your terminal shows a warning that the attempt was ignored and suggests `/chrome` or `--chrome` for turning it on yourself. The setting Claude Code skips in those files is `CLAUDE_CODE_ENABLE_CFC=1`.